Reading the code is still needed to remove every bug, according to Kris Efland, VP of Engineering at Deepgram, even though the first working version has become easy with Claude. As he put it: "Getting 'water through pipes' is easy now. Getting all the bugs out still requires reading the code." In practice, Deepgram assigns a single responsible human to each deliverable and has a person sign off on each production change.